**`roles/cloudkms.admin` for the person who makes the key**

`roles/cloudkms.admin`, or an equivalent role, lets a Google Cloud user create key rings and keys and set IAM policy on them, which is the access needed to build a Google Cloud KMS key for Claude's customer-managed encryption keys (CMEK). The role is one of three things that person needs. The Cloud KMS API must also be turned on, and the Anthropic organization ID must be at hand.